Inside the GitHub repository anthropics/claude-code-playground, `claude-code/workflows/` is laid out with one folder for each person or workflow whose Claude Code setup it holds. A folder path takes a form such as `workflows/<name>/`. Every entry follows the repository's `_template/README.md`, and an entry should be runnable, or at least reproducible, using nothing but its own folder.